Claude usage bundles can be bought more than once in the same month. You can purchase as many as you like up to your monthly limit, which is $2000 in value for Pro, Max, and Ultra plans and $3000 in value for Team plans. Bundles are prepaid, discounted usage credits in $50, $250, and $1000 sizes, and the limit counts their total value rather than the number of purchases.